# Signing in to Claude Code

The Claude Code CLI prompts for a login on first use and then stores it. Four kinds of account are accepted.

The recommended kind is a Claude subscription: Pro, Max, Ultra, Team or Enterprise. A second is Claude Console, which provides API access with pre-paid credits. For both of these, the user follows the prompts in the terminal and completes authentication in a browser.

The third kind is access through an enterprise cloud provider, namely Amazon Bedrock, Google Cloud's Agent Platform or Microsoft Foundry. The fourth is a self-hosted Claude apps gateway, which applies only if the user's organization runs one. In that arrangement an admin configures the gateway URL in advance. The `/login` command then opens directly on the **Cloud gateway** screen, and the user signs in with corporate SSO (single sign-on).

The login prompt can be skipped, under two conditions that must both hold. The `ANTHROPIC_API_KEY` environment variable has to be set, and the user has to approve the key when Claude Code asks whether to use it.

The first account is not a permanent choice. Typing `/login` inside a running session switches accounts or re-authenticates. It is one of three commands worth knowing from the start:

| Command | What it does in a running session |
|---|---|
| `/login` | Switches accounts or re-authenticates |
| `/help` | Shows the available commands |
| `/resume` | Continues a previous conversation |